**Design note: a vault detail view for an internal tool on Claude Platform on AWS**

*Goal.* An operator pastes a vault ID and sees which vault it is. A vault is the Claude Managed Agents object that holds credentials for agent sessions.

*Endpoint.* The tool needs one record at a time, which matches Retrieve a Vault in the Claude API: `GET /v1/vaults/{vault_id}` fetches a single vault by ID. The endpoint is in beta, and the tool's README should say so.

*Constant headers.* The values `anthropic-version: 2026-10-21` and `anthropic-beta: managed-agents-2026-04-01` are defined once in shared configuration. Anthropic's examples use this identical pair on the direct API, on Claude Platform on AWS and on Google Cloud, so the constants need no per-platform branch.

*AWS-specific headers.* Requests are signed with AWS credentials and, following Anthropic's example for Claude Platform on AWS, carry two further headers filled from the environment:

```bash
-H "x-amz-security-token: $AWS_SESSION_TOKEN" \
-H "anthropic-workspace-id: $ANTHROPIC_AWS_WORKSPACE_ID"
```

The first passes the AWS session token and the second names the workspace.

*What the view displays.*

- The heading is `display_name`, the human-readable name, such as "Example vault".
- A small table lists `metadata`, a key-value object such as `{"environment": "production"}`, with one row per key.
- A footer shows `created_at` and `updated_at`, which arrive as timestamps in the form `2026-03-15T10:00:00Z`.